**Welcome Note: How Our Agents Remember Things**

Hi, and welcome aboard. Before you touch the support assistant, you should know how it keeps knowledge between runs on Claude Managed Agents.

Start from the default: each session is blind to what the agent learned in previous sessions. Anything we want carried forward goes in a *memory store*, a collection of small text documents that belongs to the workspace and outlives any one session. Memory stores are in public beta. If your installed Python SDK has no `client.beta.memory_stores`, upgrade to the latest release before doing anything else.

Making a store in Python takes two arguments:

```python
store = client.beta.memory_stores.create(
    name="User Preferences",
    description="Per-user preferences and project context.",
)
print(store.id)  # memstore_01Hx...
```

The `description` is handed to the agent so it knows what is inside. Write it with the model as your reader, not a colleague browsing a list.

Once a store appears in a session's `resources[]`, the platform mounts it into the container as a directory. The agent uses its ordinary file tools on that directory, and a note in the system prompt lets it know the mount exists.

We have one firm rule. Credentials, API keys and tokens never go into a memory store. Memory content comes back verbatim in future contexts, so a key saved a single time gets replayed into every later session that mounts the store. When the agent needs a secret, we supply it as a vault `environment_variable` credential.